**Checking before I write overrides: in the Zoom Video SDK for Windows, the bind, unbind, start and stop responses for incoming live streams share one signature, and the status response is the odd one out?**

Correct. `onBindIncomingLiveStreamResponse`, `onUnbindIncomingLiveStreamResponse`, `onStartIncomingLiveStreamResponse` and `onStopIncomingLiveStreamResponse` on the callback interface `IZoomVideoSDKDelegate` each take `(bool bSuccess, const zchar_t* strStreamKeyID)`. The fifth incoming live stream callback, `onIncomingLiveStreamStatusResponse`, takes `bSuccess` and an `IVideoSDKVector<IncomingLiveStreamStatus>*` instead of a stream key ID. The Windows API reference in the partner-built Zoom plugin (Anthropic's knowledge-work-plugins repository) lists `onLiveStreamStatusChanged` separately, as the live stream callback.

```cpp
virtual void onBindIncomingLiveStreamResponse(bool bSuccess, const zchar_t* strStreamKeyID) = 0;
virtual void onIncomingLiveStreamStatusResponse(bool bSuccess,
                                                IVideoSDKVector<IncomingLiveStreamStatus>* list) = 0;
virtual void onLiveStreamStatusChanged(IZoomVideoSDKLiveStreamHelper* pLiveStreamHelper,
                                      ZoomVideoSDKLiveStreamStatus status) = 0;
```